**A custom tool definition with no code behind it**

To let the head-of-research agent ask for analyst work, Anthropic's research-desk workshop (in the cwc-workshops GitHub repository, built on Claude Managed Agents) has participants declare a tool without implementing it. Only a name, a description of when the head should reach for it, and a JSON schema are written; the schema takes `tickers` and, optionally, `focus`. The actual work is left to the app's own server, which becomes the implementation in Act 5. The declaration lives in `src/lib/provision.ts` as TODO(workshop-4), and the tool is called `dispatch_analysts`.